External URLs were left out of the MVP (initial version) of MCP Apps, the Model Context Protocol (MCP) extension for interactive interfaces. SEP-1865, created on 2025-11-21, recognized them as one of the easiest content types for servers to adopt, since regular apps can be embedded. It deferred them over three concerns: model visibility, the inability to screenshot the content, and the review process. The proposal added that external URLs may effectively be supported through its new `externalIframes` capability. SEP-1865 is Final and does not track later protocol changes.